Within 24 hours is the deadline for telling the sponsor about a major protocol deviation, meaning one that affects participant safety, rights or welfare, data integrity or study results. The Institutional Review Board (IRB) hears of it as well, on the IRB's own requirements, which typically allow 5-10 days. Minor deviations still reach the sponsor, but through routine reporting when data are transmitted, and a deviation log is kept at the site. This reporting scheme belongs to Section 10.10 of preliminary protocols drafted by Anthropic's clinical-trial-protocol skill.